A bakery owner keeps meaning to post about her shop every week, but the posts fall behind once the ovens get busy. She would like help writing them, though she worries that an assistant might publish something she never saw.

Bolta for Social Media, a plugin listed in the Claude marketplace, addresses both concerns. According to its listing, it plans, writes and schedules social media posts in the user's voice, keeps weekly posting going through Bolta routines, and runs campaigns for launches, such as a new seasonal loaf. On her second worry, the listing says: "By default nothing goes out until you say yes." Under that default, a post waits for her approval before it is published. She installs the plugin with the "Add to Claude" button on its marketplace page.